**Our security team wants visibility into how staff use Claude inside Word, Excel, PowerPoint and Outlook. What can they monitor, and how?**

On Claude Enterprise plans, a security team has two ways to see activity in the Claude add-ins for Microsoft 365. The team can review add-in sessions through the Compliance API, or it can stream activity to the organization's own OpenTelemetry collector.

The plan condition matters. Anthropic's December 16, 2026 announcement made Claude for Outlook generally available on all paid plans, but it described these monitoring controls as features of Enterprise plans. The same group of controls includes encryption of add-in data with customer-managed keys.